`read-only`, as a field in the `--add-endpoint` value of an NVIDIA OpenShell network rule, permits three HTTP methods: `GET`, `HEAD` and `OPTIONS`. A `POST` sent to that same host is still answered with a 403. The OpenShell self-hosted sandbox demo for Claude Managed Agents in anthropics/claude-quickstarts passes it to `openshell policy update` when it opens example.com to curl inside a session's sandbox:

```sh
--add-endpoint example.com:443:read-only:rest:enforce
```